"Claude Code Monitoring Implementation (Amazon Bedrock)" is a guide that gives detailed guidance on monitoring Claude Code usage on Amazon Bedrock. It is published on GitHub in the repository `aws-solutions-library-samples/guidance-for-claude-code-with-amazon-bedrock`, where it is the file `assets/docs/MONITORING.md` on the `main` branch. Its full address is https://github.com/aws-solutions-library-samples/guidance-for-claude-code-with-amazon-bedrock/blob/main/assets/docs/MONITORING.md.